**Briefing: Voice conversations in Claude Code**

Claude Code on web and desktop supports spoken conversation with Claude. Anthropic announced the feature in the claude.com changelog entry on voice conversations in Claude Code, and released it as a beta.

**The entry point.** A voice conversation begins inside a Claude Code session. The control is labeled Talk to Claude, and selecting it starts the conversation.

**The behavior.** Once voice is on, Claude Code keeps the conversation going. Anthropic describes its part in the exchange as "doing what you ask and reporting back." A spoken request is therefore something Claude Code acts on, and an account of the work comes back to the user within the conversation.

**The session types.** Voice is not tied to one kind of session. It works in cloud sessions, and it works in local sessions too.

**The plans.** Four plans carry the beta:

- Pro
- Max
- Ultra
- Team

Taken together, these points describe who can speak to Claude Code and where. A subscriber on Pro, Max, Ultra, or Team who uses Claude Code on web or desktop can select Talk to Claude in a cloud or local session, ask for work aloud, and have Claude Code carry it out and report back.